Developers using the Anthropic managed version of Claude Models on Google Cloud have a dedicated TypeScript client, currently in beta. They tell it which workspace to use through either the environment variable `ANTHROPIC_GOOGLE_CLOUD_WORKSPACE_ID` or a `workspaceId` value handed to the constructor. The package to add is `@anthropic-ai/google-cloud-sdk`, not the `@anthropic-ai/vertex-sdk` package that serves the Google managed version:

```bash
npm install @anthropic-ai/google-cloud-sdk
```

The client that this package supplies is called `AnthropicGoogleCloud`.